**One marker, many blocks: how explicit cache breakpoints reach backward**

Prompt caching in the Claude Messages API stores a prefix of the prompt so that later requests can resume from it. An explicit breakpoint is the key `"cache_control": {"type": "ephemeral"}` placed on a particular item, and it marks where the cached prefix ends. Items before it are included without markers of their own. Three common patterns rely on this.

*Tools.* The marker goes on the last entry of the `tools` array, as a top-level key of the tool object beside `name`, `description` and `input_schema`. That tool and all tools before it are cached as a single prefix. With `get_weather` first and `get_time` second, only `get_time` is marked:

```json
{
  "name": "get_time",
  "description": "Get the current time in a given time zone",
  "input_schema": {
    "type": "object",
    "properties": { "timezone": { "type": "string" } },
    "required": ["timezone"]
  },
  "cache_control": { "type": "ephemeral" }
}
```

The first call counts both definitions in `cache_creation_input_tokens`, and calls within the cache lifetime count them in `cache_read_input_tokens`.

*A large document.* When `system` holds an instruction text block followed by a document text block, marking the document caches the whole system message, unmarked instructions included. The question in `messages` comes after the breakpoint and stays uncached.

*A conversation.* Two markers are used: one on the long system prompt block, and one on the last text block of the newest user message. If that message contains "Good to know." followed by "Tell me more about Mars.", only the second block is marked. Earlier turns carry no marker.